# Troubleshooting: Claude Prompt Caching Is On but Reads Stay at Zero

**Symptom.** A Python app calls `claude-opus-5-6` repeatedly with `cache_control` set, yet `response.usage.cache_read_input_tokens`, the count of tokens served from cache, remains zero.

**Background.** Claude API prompt caching is a prefix match. The prefix is the leading part of the request's content, and it has to repeat exactly. Changing one byte anywhere in it invalidates everything that comes after the change.

**Check 1: Does the system prompt change between calls?** A `datetime.now()` value or a UUID in the system prompt alters the prefix on every request. Keep the system prompt frozen.

**Check 2: Are the tools stable?** A varying tool set breaks the match. Send tools in a deterministic order, and look for unsorted `json.dumps()` output as well.

**Check 3: Where is the volatile content?** Volatile content is anything that differs per request. Because a change invalidates what follows it, its position has to be chosen deliberately.

**Check 4: How far apart are the requests?** A cache entry has a time-to-live (TTL). With `{"type": "ephemeral"}` the default TTL is 5 minutes. For longer gaps, request one hour by adding `"ttl": "1h"` to the marked block:

```python
response = client.messages.create(
    model="claude-opus-5-6",
    max_tokens=16000,
    system=[{
        "type": "text",
        "text": "You are an expert on this large document...",
        "cache_control": {"type": "ephemeral", "ttl": "1h"}
    }],
    messages=[{"role": "user", "content": "Summarize the key points"}]
)
```